An unclosed quote, an unclosed bracket and a tab character are the three mistakes to hunt for when a Claude Approvals policy file is rejected over its syntax. Indentation in the file should be spaces. Claude Approvals, the check that tells a GitHub pull request who has yet to approve, gives a line number to start from, so search around that line. The refusal that carries it begins with the words "this is not YAML".